# Reviewing an internal wiki draft about EFS on Claude Platform on AWS

A teammate drafted three lines of guidance for a company that offers Enterprise Frontier Safeguards (EFS) on Claude Platform on AWS. Each line needs a correction, and the same corrections apply on Claude Models on Google Cloud (Anthropic managed).

> "To cover our own team's work, set up EFS for the internal organization in the Verification Portal."

**Change the route.** The Verification Portal, opened from the Claude Console, is where an admin accepts the terms for offering EFS to customers. For the team's own work in an internal organization, the company contacts its Anthropic account team and doesn't use the portal.

> "Create a few user profiles to try things out, then tell Anthropic we want a single profile for the whole app."

**Reverse the order.** User profiles are part of onboarding customers to EFS. A company that intends to use one user profile for its whole application asks the account team first, before it creates any profiles. Trial profiles would break that order.

> "Download the eligibility list with the API from any organization we have."

**Narrow the claim.** The eligibility list also belongs to customer onboarding. The API download is made from a Claude Platform organization that meets two conditions: it's approved to offer EFS, and it has accepted the EFS terms. The draft also omits the second way to get the list, which is to have the account team send the file.

## Revised text

> "For EFS on our internal organization, contact the account team. If we want one user profile for the whole application, ask the account team before creating any profile. Download the eligibility list by API from a Claude Platform organization that's approved to offer EFS and has accepted the EFS terms, or ask the account team to send it."